Moving a Claude tool from a PHP service to a Java or Ruby one changes how the executable tool object is created for the tool runner, the Claude API's beta helper that runs tools automatically. PHP constructs it with `new` and the named arguments `definition:` and `run:`. Java calls a static factory, `of`, with a class and a lambda. Both objects are called `BetaRunnableTool`, found in `Anthropic\Lib\Tools` and `com.anthropic.helpers` respectively. A Ruby port inherits from `Anthropic::BaseTool`.

```php
use Anthropic\Lib\Tools\BetaRunnableTool;
// new BetaRunnableTool(definition: [...], run: ...)
```

```java
import com.anthropic.helpers.BetaRunnableTool;
// BetaRunnableTool.of(CalculateSum.class, input -> ...)
```

```ruby
class CalculateSum < Anthropic::BaseTool
  # doc, input_schema, call
end
```